# Five mistaken assumptions about Claude model metadata

The Models API lists available Claude models with their fields and a `capabilities` object. These assumptions lead to bugs.

**1. "The model family can be parsed from the ID."** Read the `line` field instead of inferring it from `id`. Both Claude Opus 4.5 and Claude Opus 4.6 report `opus`, which makes `line` suitable for grouping models in a picker.

**2. "`line` is always one of a few known strings."** It is `null` for a model that belongs to no line, and Anthropic might add more lines, so the set isn't fixed.

**3. "`server_tools.supported: true` means all server tools work."** It means that the model accepts web search, code execution, or both. Web fetch and other server tools aren't covered. The per-tool flags, `server_tools.web_search.supported` and `server_tools.code_execution.supported`, promise at least one accepted version rather than all versions. A request can also fail because of organization settings, as when an administrator has disabled web search.

**4. "The two thinking flags always agree."** Claude Sonnet 5.5 is a counterexample. Its `thinking.types.between_tools.supported` is `true`, so it accepts `thinking: {type: "between_tools"}`, which turns off up-front thinking. Its `thinking.types.disabled.supported` is `false`, so `thinking: {type: "disabled"}` draws a 400 error.

**5. "A published price means any organization can use the model."** Claude Mythos 5.2 lists $8 input / $40 output per million tokens, and Claude Mythos 5.1 and Mythos 5 list $10 / $50, each with a 1M-token context window and 128K max output. All three have limited availability. Access requires verification through one of Anthropic's programs, such as the Cyber Verification Program, and you request it by applying to the program that covers your use case.